"Sensitive", in the Early Reachability Audit of Anthropic's Claude Security plugin for Claude Code, describes a path where a defect would be high-consequence. Seven properties qualify: parsing or decoding attacker-controlled input (protocol messages, certificates, compressed payloads, file formats); cryptographic operations on attacker-supplied material; allocation or indexing driven by attacker-controlled lengths and counts; credential handling and the authentication decision itself; session or connection state mutation that persists across messages; privilege operations, process creation or filesystem access influenced by the input; and execution inside the most privileged process instead of a sandboxed or privilege-separated child. Claude records each property a path has, along with the code that shows it.